**If I match token-created events against token-revoked events, do I get an accurate list of live Claude Security API tokens?**

Not reliably, because the revocation record is incomplete. In the Compliance API feed (`GET /v1/compliance/activities`), `claude_security_access_token_revoked` records that a user revoked one of their personal access tokens for the Claude Security API. It names the token in `token_id`, a tagged ID such as `"sctk_..."`, and `claude_security_access_token_created` activities carry the same field.

Some revocations are not recorded, for example those made outside Claude Security. A token with a creation activity and no revocation activity may therefore already be revoked. A revoked activity confirms that a revocation happened, while a missing one doesn't prove that the token still works.